**No call is skipped, even with an unrecognized name**

Imagine a `tool_use` block whose name is `lint`, reaching a program that handles only `run_tests`, `list_packages` and `wait`. Anthropic's Python example for Claude async tools still answers it. The answer is a `tool_result` with the call's ID in `tool_use_id`, the content "Unknown tool: lint", and `"status": "failed"`. It joins the other first results of that Messages API response. The code responsible is the `case _:` arm of the match on the tool name, where the text is built as `f"Unknown tool: {call.name}"`.